**Q: I'm scripting our ZDR onboarding on Claude Platform. Which parts are setup and which parts loop per customer?**

A: When end customers apply to Anthropic for zero data retention (ZDR), the process has six steps. Steps 1 and 2 run once: separate traffic into a ZDR workspace and a 30-day-retention workspace, then accept the Platform Zero Data Retention terms and check that access is on. Steps 3–6 repeat for every end customer: create the user profile, send the enrollment link, check for approval, and move the traffic. Keep traffic moves out of your setup phase. Even with access confirmed, no end customer's requests move to the ZDR workspace until step 6, the final step for that customer.